**Awaiting confirmation: which code pauses**

A call awaiting confirmation pauses only the code that needs its result. This holds for async tools in Claude Managed Agents (beta), where the agent calls tools from scripts. Three things can proceed in the meantime: the agent itself, its other scripts, and the other calls in the same script. One exception applies, which is that the server can delay a call.